A startup founder developing a new therapy fears that the back half of her study plan will be boilerplate that could describe any product. The clinical-trial-protocol skill in Anthropic's anthropics/healthcare repository generates Sections 8-11, the operational, assessment and statistical sections, by following the selected template's structure while adapting the content to the specific intervention and indication. Claude draws on four inputs: the sample size calculation results in `waypoints/02_sample_size_calculation.json`, the intervention metadata, the clinical research summary and the existing protocol draft. The selected template supplies structure and regulatory requirements, and those four inputs supply the details of her trial. The output is a preliminary protocol and does not constitute FDA or IRB determination or approval.